Testable variants of a TikTok ad's hook, proof and call to action (CTA) can be drafted by a skill that also reviews vertical ads and interprets their video retention. It ships in TikTok Ads Optimizer - Automations.app, a plugin available through the Claude marketplace on claude.com, and its name there is tiktok-ads-creative-retention.